Besides searching for homes and rentals, the Zillow plugin for Claude supplies four kinds of information, as its Claude marketplace listing describes them. It gives detailed property information by address, real estate insights for cities and neighborhoods, Zestimate home value estimates, and information on local market trends. A Zestimate is Zillow's name for its estimate of a home's value.